Public paste sites and gist services start out beyond the trust boundary in Claude Code's auto mode, the mode where a classifier checks tool calls instead of prompting for routine permissions. A team that shares snippets through such a service has to name it before the classifier changes that view. The place to name it is the Internal sharing / snippet hosting entry of `autoMode.environment`.